A shared commitment to making education more accessible and equitable was one reason, beyond technical capability, that the learning company Solvely felt aligned with Anthropic. "Working with Claude feels like a true partnership in pursuit of something meaningful," one of its founders said in Anthropic's case study, noting that Anthropic's broader mission resonates with the company. The speaker was Dr. Nick Yuan, Solvely's co-founder and AI Lead.